# Security review inside a Claude Code session

A vulnerability in generated code can be caught while the code is being written or after it is proposed for merging. Anthropic has a tool for each moment. The security-guidance plugin for Claude Code works inside the session: Claude checks its own changes for common weaknesses, including injection, unsafe deserialization and unsafe DOM APIs, and repairs them before any pull request exists. Code Review works on the pull request itself. The two are companions: the plugin shrinks the set of problems that arrive at the PR, and Code Review catches those that still get there. Human reviewers downstream are left with less security review to do. The plugin's subject is the changes Claude is writing, so scanning an existing codebase calls for a different tool.

After installation the plugin runs automatically. It inspects Claude's work at three moments, each at its own depth:

| Moment | Method |
|---|---|
| Every file edit | Fast pattern match for risky calls, without a model call |
| End of every turn | Background model review of all that the turn changed |
| Every commit or push that Claude makes | Deeper agentic review that reads the surrounding code |

A turn is one round of exchange: the user sends a message, then Claude works and replies.

These layers are also the unit of configuration. Each one accepts rules that you write yourself, and each can be switched off without affecting the other two. A single built-in check cannot be deleted from a layer. For the per-edit layer, additional patterns belong in a file named `security-patterns.yaml`.